Anthropic's article "Extending Claude's capabilities with skills and MCP servers," published December 19, 2025, offers a short rule for deciding between two ways of extending Claude. It reads: "If you're explaining how to do something, that's a skill. If you need Claude to access something, that's MCP." A skill here means reusable procedural knowledge for Claude, while MCP stands for Model Context Protocol, which connects Claude to third-party tools. The article notes that the choice for a specific workflow isn't always obvious.